Code sessions in Windows Subsystem for Linux (WSL) work with Claude Models on Google Cloud (Anthropic managed) through in-app Google sign-in in Claude Desktop 20.10192.0 or later, provided **Google OAuth scopes** is left empty. Claude Code inside the WSL distribution then receives the user's short-lived access token. Earlier versions can refuse to start these sessions. Claude Desktop refuses them when the method is gcloud sign-in or a credentials file, so use a helper script, an executable that prints a Google access token, in place of those two methods.